Two properties of an engineer's CAD model need attention before any variants are generated. External references or in-context relationships can be broken by variant generation, which calls for a warning up front. The other problem is a model whose geometry is not properly driven by its parameters, which must be detected and reported first. Design-space-explore, the Autodesk Fusion skill in Anthropic's Claude for Manufacturing plugin, checks for both and considers the non-parametric model its most likely blocker in real use.